Sync from GitHub, the option that fills a Claude design system from a code repository, treats components as optional. Claude lists the components it found and asks which of them to include. Bringing them in means running the project's build, so Claude asks before it does that. Design systems, which teach Claude a company's brand, are in beta on Pro, Max, Ultra, Team and Enterprise plans and aren't available on Free.